A funder reviewing Pacific Community Ventures (PCV), a Bay Area community development financial institution (CDFI), wants to know what its leaders hope to build next. They named two things to Anthropic in June 2026, both still goals at that time. Chief Data Officer Sachi Shenoy said she would love to build an internal knowledge base with Claude, since PCV holds much information, a lot of it in staff members' heads. She wants it rich enough that everyone at PCV can self-serve when they need a historical data point or a stat for a report. CEO and President Bulbul Gupta named the bigger goal: a national financial model designed for underserved entrepreneurs and communities, built from the data of CDFIs across the country "rather than borrowed from anyone else."